Claude Models on Google Cloud (Anthropic managed), the Anthropic-operated Claude API reached through a Google Cloud project, hands two jobs to Google Cloud services. Access is controlled by Google Cloud IAM, Google Cloud's system for managing permissions. Billing is handled by Google Cloud Marketplace. Anthropic states that a team already running on Google Cloud therefore uses Claude through the access and billing it has.